A biotech company's onboarding script invites each new hire to Claude Enterprise, then runs an hourly job that tries to put the person on their team. The job fails with 404 until the hire finally accepts.

The polling is unnecessary. The Admin API's add-group-member endpoint works only for existing organization members. For someone who has not joined, pass `rbac_group_ids` when creating the invite with `POST /v1/organizations/invites`, and the groups are assigned when the person accepts. In the Python SDK:

```python
client = anthropic.Anthropic()

invite = client.organization.invites.create(
    email="newhire@example.com",
    role="managed",
    rbac_group_ids=["rbac_group_01UvWxYzAbCdEfGhIjKlMn"],
)
```

Creating the invite needs the `write:members` scope, and a non-empty `rbac_group_ids` also requires `write:rbac_groups`. Organizations whose identity provider provisions users automatically (JIT or SCIM) cannot create invites through the API.